An insurance-quote assistant's maintainer would like to automate his trial-and-error over models and prompts, but he fears a script that burns through money overnight without asking. The Claude API skill's `hillclimb` command suits him. It drives a search over configuration changes, such as the model, the effort level and prompt edits, scoring each against an evaluation set.

Before spending anything, `hillclimb` asks four questions, presents a plan, and waits for approval. When Anthropic ran it on tau2-bench retail on September 6, 2026, the last question began:

```
One pass over the full set is 114 cases x 1 rep on claude-opus-5, roughly 22 minutes.
```

That plan left the user simulator, grader, caching, temperature and tasks unchanged. Read the plan with cost in mind: that search went on to spend $179 USD on evaluation runs and $228 USD on its own tokens.